**Q: I got Binder Gauntlet working on one GPU box and I'm moving it to our cluster. What does the folder setup involve, and how long will it eat?**

Expect 15 to 30 minutes the first time, most of it spent finding out what your cluster calls its GPUs. This is step 2 of Route B, the batch-job route in Anthropic's Binder Gauntlet guide. Prepare the folder as on the single machine, then fill in the Kubernetes or Slurm block of `TOOLS.md`, the file describing where GPU work runs. On Slurm, use the shared filesystem. Ask Claude to read that block, set up the work volume if you are on Kubernetes, submit one short test job that prints `nvidia-smi` and each tool's version, show the result and stop. Wait until the job has run on a GPU node and every tool has responded.